A Zoom Contact Center rejoin flow that breaks can often be traced to uninitialized app lifecycle hooks or context, to a rejoin URL or web relay page that was never configured, or to a mismatch in the scheme or host of the deep link. Those three are the likely causes given for the symptom "Rejoin Flow Fails" in "Common Drift and Breaks", a guide in the Contact Center skill of the Zoom plugin for Claude.